**Matching by meaning instead of by word**

A user asks, "How many bugs did engineers fix this year?" One document chunk is a medical passage that happens to contain the word "bug", and another is a software passage about infection vectors. A keyword search, which looks for exact word matches, would notice the medical chunk's "bug". The approach that considers the meaning and context of the question and of every chunk, using text embeddings (numbers that represent meaning), is called semantic search. In retrieval-augmented generation (RAG) pipelines, such as those built with the Claude API, it is the most common method of finding relevant chunks.